An infrastructure engineer configured a primary and a backup upstream for the same model on her Claude apps gateway, each with its own contracted rate. Developers' status lines in Claude Code only ever reflected the primary's price, and she wondered whether the backup row was broken.

It isn't. With Claude Code v2.1.268 or later on the server, the gateway sends rates to clients through the `modelPricing` managed setting. Unless a policy's `cli` block already sets `modelPricing`, the gateway adds two things: the `pricing.multiplier`, and, for every model ID a client can request, the override row of the first upstream that serves that ID.

A rate that only a failover upstream charges stays on the gateway and isn't sent to clients, which is why her backup price never appears for developers.